Kenji, a developer at a hedge fund, is documenting which functions his colleagues' Claude integration exposes. A trader has asked whether there is anything for deals, event risk or article headlines, and Kenji needs the exact names.

He finds them in the Claude marketplace listing for the Fitch Solutions plugin, which covers Fitch Ratings, CreditSights and BMI content. Ten of its 18 tools begin with `cs-`:

```
cs-get-article-headlines
cs-get-articles-content
cs-get-business-profile
cs-get-companies
cs-get-core-scores
cs-get-credit-views
cs-get-cs-views
cs-get-deals-and-tranches
cs-get-event-risk
cs-get-key-metrics
```

By name, the trader's topics correspond to `cs-get-deals-and-tranches`, `cs-get-event-risk` and `cs-get-article-headlines`. Two spellings need care. One name uses the singular "article" while `cs-get-articles-content` uses the plural, and `cs-get-credit-views` and `cs-get-cs-views` are separate tools. The remaining eight Fitch Solutions tools start with `rdr-`.